**How much setup does a new Claude Code user need?**

Priya, a backend developer, has blocked out an afternoon to write instructions before she lets an AI coding tool near her repository. With Claude Code, she can skip most of that work. Claude Code is built so that, in most cases, a first plain prompt in a fresh session does the right thing with no setup.

Her time is better spent on what Claude can't see from the code alone. Examples are a deploy process that lives in a colleague's head, a file that must never be read, a check that has to pass before anything counts as done, and a budget to stay under. No default can know those things about her project, so a small amount of setup pays off there. Priya can start with a plain prompt and add setup for gaps like these.